During a multi-step database migration, Tobias wants Claude Code to leave the conversation at full length until the last step is done. He needs a script to decide when condensing the conversation, which Claude Code calls compaction, must not go ahead.

Claude Code 2.1.105 (April 13, 2026) added PreCompact hook support for this. A hook is a script that Claude Code runs at a given event, and a PreCompact hook could block compaction in either of two ways. One was to exit with code 2:

```bash
#!/bin/bash
if [ -f migration.lock ]; then
  exit 2
fi
```

The other was to return this JSON:

```json
{"decision":"block"}
```

In the script above, `migration.lock` is Tobias's own marker file, which he creates when the migration starts and deletes when it ends.